# Scenario: zooming in on a usage spike, from days to minutes

An operations engineer at a Claude Enterprise organization is told that token usage jumped sometime last quarter. Her old habit was the legacy `usage_report`; her team now uses `/analytics/usage` from the beta Usage and Cost Analytics API.

**Can she reach back that far?** The date limits are those she already knows. The earliest date, the 456-day lookback and the 31-day span per request are shared with the legacy Claude Enterprise reports, so a quarter takes several requests. The metric fields and `data_refreshed_at` are also unchanged.

**Finding the day.** The legacy `usage_report` and `cost_report` cut the range into `1d` buckets by default through `bucket_width`. The parameter is now `time_bucket_width`, with the same values and no automatic daily split, so she sets `time_bucket_width=1d` herself. Doing so obliges her to send `ending_at`, which the legacy reports treated as optional.

**Reading the result.** A legacy page held buckets, oldest first, empty ones included, each cut off at its top 100 groups, and `limit` counted buckets. She now receives a row for every combination that has data, with `limit` counting rows. `order_by` can rank those rows by a metric across the whole range, which suits a hunt for the peak, or she can order them by time bucket.

**Finding the minute.** With the day identified, she requests `1m` buckets for that day only. Such a request is capped at 24 hours, against 31 days on the legacy reports.

**Narrowing to a person.** To check one user, she puts the tagged `user_...` ID in `actor_ids[]`, the replacement for `user_ids[]`.